# Questions and answers about the Zoom plugin's `zoom-oauth` skill

**What is `zoom-oauth`, and where is it kept?**
It is the reference skill for Zoom authentication inside the Zoom plugin for Claude. The GitHub repository anthropics/knowledge-work-plugins holds it at `partner-built/zoom-plugin/skills/oauth/SKILL.md`.

**When is it meant to be used?**
Its description places it after routing to an auth workflow. At that point it helps with choosing app credentials, grant types, scopes or token refresh behavior, and with debugging Zoom OAuth failures.

**Which general phrases are listed as triggers?**
The list includes `zoom oauth` and `zoom authentication`, along with the token phrases `zoom access token` and `zoom refresh token`.

**Are particular flows named in the triggers?**
Several are. Both `server to server oauth` and its short form `s2s oauth` appear, as do `authorization code flow`, `device authorization` and `pkce`.

**What does the `pkce` trigger refer to?**
PKCE is short for Proof Key for Code Exchange, which RFC 7636 defines. The skill gives the pronunciation as "pixy" and says that public clients, those unable to keep secrets, should use it.

**Which failures have triggers of their own?**
Three error numbers are listed individually, as `oauth error 4709`, `oauth error 4733` and `oauth error 4735`. The phrase `redirect uri mismatch` is a trigger as well. For a wider range, the skill links to `troubleshooting/common-errors.md`, which addresses error codes 4700-4741.